`thinkingTokens` is an integer key in `ModelUsage`, the per-model entry type of `ResultMessage.model_usage` in the Python Agent SDK. It holds the thinking tokens that the model generated, which are already counted in `outputTokens`. The key requires Python Agent SDK 0.2.150 or later, whose bundled CLI records it. It is absent until a turn runs on a Claude Code version that records it, and the TypedDict doesn't declare it, so read it with `.get()`.

```python
thinking = entry.get("thinkingTokens")  # entry is a ModelUsage value
```